`fallbackModel` (TypeScript) or `fallback_model` (Python) names a backup model for a Claude Agent SDK session. When the primary model is overloaded or unavailable, the session switches to the backup. The switch is not permanent: the primary is retried at the start of each user turn, and the session goes back to it once the outage passes.

```python
options = ClaudeAgentOptions(
    model="claude-fable-5",
    fallback_model="claude-opus-5",
)
```